`user_input`, `client_tool_results` and `server_tool_results` are the keys of `url_sources`, an optional parameter of the Claude API's web fetch tool. Each key matches one allowed origin for fetchable URLs and starts at `{"type": "all"}`. With them you can shut off an origin or narrow tool results to certain tools. Supported versions are `web_fetch_20250910`, `web_fetch_20260209`, `web_fetch_20260309` and `web_fetch_20260318`. Written out, the defaults look like this:

```json
{
  "type": "web_fetch_20260318",
  "name": "web_fetch",
  "url_sources": {
    "user_input": { "type": "all" },
    "client_tool_results": { "type": "all" },
    "server_tool_results": { "type": "all" }
  }
}
```